`{"type": "browser_toolset_20260801"}` is the complete object that switches on Claude's browser use tool, the toolset for navigating, reading, and interacting with webpages in a browser your application runs. It belongs in the `tools` array of a Claude Messages API request and carries no `name` field. By default the object exposes 27 member tools, meaning individual browser actions that Claude can call.

```python
tools=[{"type": "browser_toolset_20260801"}]
```

That line is the `tools` argument as written for the Anthropic Python SDK.